Homeowners talk through a kitchen remodel with a renovation planner over many turns, and every turn resends the whole history. The developer has written a helper that strips a reuse marker from the previous message and attaches it to the newest one.

Automatic caching, one of two ways to enable prompt caching in the Messages API, makes that helper unnecessary and is the best fit for multi-turn conversations with a growing history. A single top-level `cache_control` field tells the system to put the cache breakpoint, where the cached prefix ends, on the last cacheable block. Everything up to and including that block is cached, and the breakpoint moves forward as the conversation grows.

```python
client = anthropic.Anthropic()
history = [{"role": "user", "content": "Where should the sink go?"}]

response = client.messages.create(
    model="claude-opus-5-6",
    max_tokens=1024,
    cache_control={"type": "ephemeral"},
    system="You help plan home renovations.",
    messages=history,
)
```

Later requests with the same prefix reuse the cached content automatically.